**Q: We maintain an older app that still runs on PHP 8.0, and I figured any PHP 8 release would be fine for Anthropic's library. Am I right?**

No, PHP 8.0 is below the minimum. The Anthropic SDK for PHP requires PHP 8.1.0 or later, so an application on 8.0, or on any 7.x release, doesn't meet the requirement. To use the SDK for access to the Claude API, move the application to PHP 8.1.0 or newer first.

Once you are on a version that qualifies, install the package with `composer require "anthropic-ai/sdk:^1.25.0"`. The PHP version isn't the only prerequisite: the SDK also needs a PSR-18 HTTP client, and Guzzle (`guzzlehttp/guzzle`) is the one to add if the project has none.